Evidence, PR, Civ Pro and Criminal are subjects where a state's rules can differ from the majority rule. If a student is drilling one of them and also sits in a jurisdiction with a state-specific component (CA, LA, VA, the FL state essay and the NY Law Exam are examples), Claude is instructed to ask which rules the session should use: Uniform Bar Exam (UBE)/majority-rule, state-specific, or a mix. Picking one without asking is ruled out. Anthropic's law-student plugin in claude-for-legal calls this the jurisdiction-rule gate of its `bar-prep-questions` skill.